Priya maintains her company's internal plugin marketplace for Claude Code. She wants engineers who start a session inside the infrastructure folder to hear about the Terraform plugin right away, before they type anything.

Claude Code can suggest a plugin when the session matches signals listed under `relevance.signals` in the plugin's `marketplace.json` entry. Of those signals, only `cwd`, a list of glob patterns tested against the working directory, can match at session start, ahead of the user's first message. So Priya adds it:

```json
"relevance": {
  "topic": "Terraform",
  "signals": {
    "cwd": ["infra"],
    "cli": ["terraform"]
  }
}
```

The `cli` signal can match once Claude runs `terraform` later in the session, but the one-line session-start notification depends on `cwd`. In the terminal, nobody sees either suggestion until an administrator allowlists the marketplace in managed settings.